**How resumed sessions and `/clear` affect an Agent SDK budget**

Resuming a session that has already spent money doesn't use up the budget of the new `query()` call in the Claude Agent SDK. The budget measures the call's own spend and ignores totals restored from the resumed session. It also begins again whenever the app sends `/clear`, so spend from before that command stops counting against it. The setting that behaves this way is named `max_budget_usd` in Python and `maxBudgetUsd` in TypeScript.